**Review comments on a Ruby rake task that attaches an EFS bucket**

The task under review uses the Anthropic Ruby SDK and the Admin API to attach a Google Cloud Storage bucket to a workspace. The bucket is for customer-owned storage, part of Enterprise Frontier Safeguards (EFS, in beta). A small shell launcher starts the task:

```bash
export ANTHROPIC_AUTH_TOKEN="$1"
rake attach_bucket
```

**Comment 1: the launcher does half of the environment setup.** Exporting the `org:admin` access token is the first of two steps. The second is removing `ANTHROPIC_API_KEY`. When both variables are present, the Ruby SDK sends the API key, as do the other Anthropic SDKs and the `ant` CLI. A teammate who has a key in their shell profile would therefore send these requests without the access token that they require. Suggested change:

```bash
export ANTHROPIC_AUTH_TOKEN="$1"
unset ANTHROPIC_API_KEY
rake attach_bucket
```

**Comment 2: the attach call passes no beta value.** Attaching is a workspace request that sets `inference_data_privacy`, and so is detaching. The SDK leaves the EFS beta header off such requests. Please hand `efs-2026-10-01` to the SDK in the attach call, and in any detach call added later. The Python, TypeScript, C#, Go, Java, PHP, and Rust SDKs need the same explicit value.

**Comment 3: the rescue block prints "attach failed" and drops the error.** Keep the error's text. In Ruby, a refused request makes the SDK call fail with an error whose text holds the whole response body, and `error.details.error_code` is in there. Python, TypeScript, C#, Go, Java, and PHP behave the same way. Anyone porting the task to Rust has to call `error_code()` on the API error instead, since Rust's error text omits the body.